`analytics-usage-cost-2026-08-24` is the beta header for reporting usage and cost by project and project tag in the Usage and Cost Analytics API. The feature serves Claude Enterprise organizations and offers three breakdowns: by claude.ai project, by project tag, or by the two together. A project tag is a key-and-value label on a project, for example `cost_code` set to `CC-4410`, so the reports can track spend for each project or for each cost code.